Cloud sessions that Claude starts in a conversation share that conversation's fate in the new unified Claude experience (Chat and Cowork unified, Enterprise plans). They are deleted, transcripts included, when the conversation is deleted by a member, by deleting its project, or under the retention period. The deletion finishes in the background after the conversation is removed. Cowork cloud sessions that a member starts directly, including in a project, are an exception: custom data retention doesn't cover them, and they are kept until the member deletes them.